**Reco connector for Claude**

Reco is a connector listed in the Claude marketplace on claude.com, where its tagline reads "SaaS & AI security context for AI-native investigations." The connector is built around Reco's MCP (Model Context Protocol) server, which connects Claude directly to the customer's own Reco tenant. Once that link is in place, the customer can ask Claude about the tenant's live security data in plain language.